Three sources must yield nothing before the Anthropic SDK turns to federation settings in the environment. It looks at constructor arguments, next at `ANTHROPIC_API_KEY` or `ANTHROPIC_AUTH_TOKEN`, and after that at an explicitly set `ANTHROPIC_PROFILE`, stopping at the first that provides a Claude API credential. Only the implicit active profile is checked later. That puts the Workload Identity Federation environment variables fourth among the five tiers of credential precedence.